**The handoff contract in the Zoom plugin's `zoom-general` router**

The handoff contract is the JSON output defined by the routing-implementation reference of the `zoom-general` skill, part of the partner-built Zoom plugin in anthropics/knowledge-work-plugins. It describes how a developer query is passed on to specialized Zoom skills. The contract has six fields: `primarySkill`, `chainedSkills`, `confidence`, `rationale`, `needsClarification` and `warnings`. The reference's TypeScript router example gives the same shape as an interface:

```ts
export interface RouteDecision {
  primarySkill: SkillId;
  chainedSkills: SkillId[];
  confidence: number;
  rationale: string[];
  needsClarification: string[];
  warnings: string[];
}
```